**Q: I inherited an eval runner for our Claude API app that has retry logic for failed cases. Before I use it to iterate on prompts, what should I look at?**

Check two things. First, find out which attempt ends up in the results. With retries, a case has several attempts, and you need to know which attempt's grade, transcript and `usage` (input, output and cache token counts) the runner writes out.

Second, confirm that retry attempts appear in cost accounting. They should not be silently absorbed. A runner that records usage for only one attempt leaves the other attempts out of the cost figure, which matters because hill-climbing (repeatedly changing the app and rerunning the eval) often targets lower cost while holding quality steady.